At a small CRM vendor, Omar runs the remote MCP server and Beth maintains the plugin that references it. They want the two entries in Anthropic's directory to be tied together. Beth was going to submit the plugin from her personal Max account, while Omar would submit the server from the company's Team organization.

That split would cost them the link. The directory, the catalog people browse inside Claude, lets a developer pair an MCP connector listing (one remote MCP server) with a plugin bundle (a plugin folder from GitHub) that references it. The condition is that both were submitted from the same organization. So both submissions should come from the company's organization, where an Owner can submit on the Team plan, through the developer portal at claude.ai/directory/manage. With the connector and the bundle under one organization, they can pair the two listings.